`more-gohighlevel-tools` is the skill in the Sales Pipeline for GoHighLevel plugin that reaches beyond deals. It reads or changes any other part of GoHighLevel and shows everything MakeBox can do there. Its description says to use it when no other installed skill fits. The plugin's other five skills, such as `update-deals` and `show-pipeline-board`, all work with deals.